An IT administrator at a logistics firm is asked every month how many employees actually use Claude. So far she has answered by emailing team leads and adding up their guesses in a spreadsheet.

The Claude API's Get Activity Summaries endpoint gives her measured figures instead. It returns organization-wide activity summaries for a date range, covering active users, assigned seats, pending invitations and adoption rates.

```
GET /v1/organizations/analytics/summaries?starting_date=2026-03-01&ending_date=2026-04-01
```

Two conditions must hold before the call works for her. The organization has to be on a Claude Enterprise plan, and the API key that she uses has to carry the `read:analytics` scope. Data typically arrives with a 1-day lag and may be revised by a few percent over the following days.